**I saw a caveat about "Covered Models" next to the Claude memory tool, so I figured its HIPAA status has the same asterisk. Am I reading that right?**

The caveat is attached to a different item. The memory tool, Claude's client-side feature for keeping files across conversations, has two data handling statuses:

| Item | Status |
| --- | --- |
| Zero data retention | Eligible (restrictions apply to Covered Models) |
| HIPAA | Eligible |

The Covered Models restriction is listed for zero data retention. For HIPAA readiness, the status is simply "Eligible", with no further details listed. Both statuses apply to `/v1/messages` requests that use the `memory` tool. The memory files themselves sit in storage that your application controls.